**Q: Who decides how my data is handled when I use Claude through Bedrock, and where do the logs end up?**

Amazon Bedrock governs data handling for Claude in Amazon Bedrock, the Messages API served on the `bedrock-mantle` endpoint. The details are in the AWS guide [Data protection in Amazon Bedrock](https://docs.aws.amazon.com/bedrock/latest/userguide/data-protection.html).

Logs go to two AWS services, CloudWatch and CloudTrail. Anthropic recommends keeping activity logs on a rolling basis of at least 30 days. That history lets you understand usage patterns and investigate potential issues.